Rahul is a data engineer at an insurance broker that keeps its tables in Snowflake. He sees Snowflake named among the servers that come with a plugin and asks whether the connection details are already filled in.

They are not. In Anthropic's knowledge-work-plugins repository, the Data Analyst plugin lists four included servers for its data warehouse category, which its files refer to as `~~data warehouse`: Snowflake, Databricks, BigQuery and Definite. Three of them, Snowflake, Databricks and Definite, are marked as placeholders whose MCP URL, the address of the server that connects the tool, is not yet configured. BigQuery is the only one without that mark. Redshift, PostgreSQL and MySQL are named as other options for the category, and any warehouse with an MCP server works.